**Headers of Delete External Storage**

The Claude API's beta Delete External Storage endpoint (`DELETE /v1/organizations/external_storage/{external_storage_id}`) accepts two Anthropic headers. `anthropic-version` is an optional string, and `anthropic-beta` is an array of `AnthropicBeta` values. Anthropic's example requests, both the one sent to `api.anthropic.com` and the one sent through Claude Platform on AWS, set them like this:

```
anthropic-version: 2026-10-21
anthropic-beta: efs-2026-10-01
```